When a component that hosts a Zoom Video SDK session unmounts, the web app has cleanup to do. The framework-integrations guide in the partner-built Zoom plugin gives it as two steps that are common across frameworks: `await client.leave();` comes first, and `ZoomVideo.destroyClient();` follows. In the guide's Vue 3 example, the pair sits inside the unmount hook:

```typescript
onUnmounted(async () => {
  if (client.value) {
    await client.value.leave();
    ZoomVideo.destroyClient();
  }
});
```